A server that runs on the user's own computer and a skill that guides Claude through PrivCo queries are the two parts a user receives from one Claude marketplace plugin. The locally running part is the Model Context Protocol server called Privco Data MCP, and the guiding part is the skill called privco-mcp-search. Together these two components make up the PrivCo Data plugin.